**Can thinking be capped at a token count on the Haiku line?**

For version 5.5 the answer is no. A developer who tries to limit reasoning to a set number of tokens with `budget_tokens` receives a 400 from the Claude API. The model thinks by default, and the only way it thinks is adaptive thinking, so there is no fixed-budget mode to select. These rules, adaptive only and on by default, belong to Claude Haiku 5.5.